CCU conversion follows a fixed order on Claude Platform on AWS and Claude in Microsoft Foundry. Anthropic rates token usage in USD at its standard per-model, per-feature rates, applies any negotiated discount, and converts what remains into Claude Consumption Units (CCUs) at $0.01 USD each. One million output tokens on Claude Sonnet 5.6 are rated at $10, which is 1,000 CCUs with no discount. A discount lowers that count, while the price per CCU stays the same.